Changes that would have altered the result of a blind comparison get the focus when advice is written for the losing skill, and the advice is ordered by impact. It can take four forms: a specific change to instructions, a tool or script to add or modify, an example to include, or an edge case to address. Producing it is step 7, "Generate Improvement Suggestions", for the skill-creator plugin's Post-hoc Analyzer agent.